A lawyer has just taken over a matter from a colleague and faces a pile of documents that she has never read. She already works in Claude, and she wants to pull out what happened, ask questions about it and check the answers without moving to another window.

Mary, a plugin listed in the Claude Marketplace, is described for this kind of work. Its tagline is "Organise, extract, draft, and verify the facts of your matter." The listing says that Mary lets users extract, interrogate and verify the complete fact record of a matter directly from Claude, which covers her three needs: gathering the facts, questioning them and confirming them.

To start, she opens the listing at claude.com/marketplace/plugins/mary and selects "Add to Claude", which opens in a new tab.